Joe Stych, Head of Product Marketing at Zapier, said in Anthropic's customer Q&A that being good at the job looks different now that his team works with Claude Cowork. In his words: "It's less about doing the reps and more about knowing which reps to do." Cowork is Anthropic's product that lets Claude complete tasks autonomously with access to local files.